Webhooks and polling are two ways for an integration to receive updates from an API: with webhooks the provider delivers updates to the client, and with polling the client calls the API repeatedly to check. Anthropic's article "How to integrate APIs seamlessly" (October 27, 2025) says the choice between them depends on three factors: latency requirements, data volume and infrastructure constraints.